`setMessagesParams()` lets the Claude TypeScript SDK's tool runner (beta) retry a truncated response. It flags state as modified, so the cut-off message isn't appended and the next iteration repeats the turn with the larger budget. Check for the `max_tokens` stop reason and break at a ceiling you choose, 8192 in this example.

```typescript
const MAX_TOKEN_CEILING = 8192;

for await (const message of runner) {
  if (message.stop_reason === "max_tokens") {
    const current = runner.params.max_tokens;
    if (current >= MAX_TOKEN_CEILING) {
      break;
    }
    const doubled = Math.min(current * 2, MAX_TOKEN_CEILING);
    runner.setMessagesParams((params) => ({ ...params, max_tokens: doubled }));
  }
}
```